Tomás coordinates a product launch with four colleagues. Each of them uploads the same brief and timeline into separate Claude chats, then explains the background from scratch. He wants one place where that material stays put for the whole team.

A Claude project is that place. It is a workspace with its own context and files, and these persist for everyone working in it. Tomás can build a project that holds the brief and the timeline, and colleagues who work in it have the same material. Whether he can open it to them depends on his organization. In Claude Enterprise, the projects sharing setting decides whether a project that one member builds can be shared with others in the organization, and how widely. Sharing a project with a group is in beta.